**Why did Tasklet pick Claude over other models?**

The deciding factor was iteration, meaning tasks where the model calls a tool, thinks and repeats. Anthropic's Tasklet case study says the team already had years of production experience with every major model family when it started on Tasklet. It had found that most models handle single-turn questions well and that the gap appears once a task requires iteration.

Tasklet CEO Andrew Lee said that on such tasks "the other models get off track after a few iterations," and that "Claude can just iterate a lot longer at a high quality level." That is Lee's assessment, given when Tasklet's product used Claude Sonnet 4.6 and Claude Opus 4.6.